# What happens to a mod's running work when the user presses Esc in Claude Code

A Claude Code mod is plugin code whose hooks act through the mods API, which every hook receives as its first argument, `$`. When the user stops a running turn, for example with Esc, the work a mod already started doesn't all meet the same end. Some of it is dropped and some waits for the user's next input. Apart from `$.prompt.submit` and `$.command.run`, this handling requires Claude Code v2.1.304 or later.

**Dropped, and the mod must repeat it.** A prompt from `$.prompt.submit` that is still queued resolves with `{ drop: 'the prompt was removed from the queue before it ran' }`. A queued `$.command.run` rejects, and the error message includes `the command was removed from the queue before it ran`. A foreground Bash or PowerShell command from `$.tool.call` that was already running and reaches its timeout before the next input is stopped rather than moved to the background. Its call resolves with `isError` set, and the output includes `Ended instead of moving to the background: plugins' input is held, by a Stop or by the host's limits.` Repeat all three from a `turn.complete` hook after the user's next input.

**Held, with nothing to do.** A one-time job scheduled with a tool such as CronCreate that comes due in the gap starts no turn and runs after the input. A recurring job loses that run and keeps its schedule. If a subagent that the mod spawned and later resumed with `$.session.send` finishes in the gap, its finish notice waits and reaches the conversation afterward.

**Lost.** A monitor the mod started keeps running, but Claude Code drops the events it raises until the user's next input, and the mod has no remedy.